An engineering lead at an online shop inherits a repository of roughly 800 files, with login code, checkout code and a public API. She wonders which kinds of dedicated reviewers would be worth adding to her Claude Code setup.

The claude-automation-recommender skill, shipped in the claude-code-setup plugin, handles this with subagents, which it describes as specialized reviewers or analyzers that run in parallel. Three of its mappings apply here. A large codebase, meaning more than 500 files, leads to code-reviewer, which does parallel code review. Auth or payments code leads to security-reviewer for security audits. An API project leads to api-documenter, which handles OpenAPI generation.

Her repository matches all three signals, though the skill's general report keeps only the 1-2 most valuable recommendations per category. If she asks about subagents specifically, it gives 3-5 options.